A roofing contractor's scheduling assistant shows a status line such as "Looking up weather for…" when Claude requests a tool. The location is always blank, because the developer reads the arguments from the first event that mentions the tool.

In a streamed Claude Messages API response, that first event is `content_block_start`, and it only announces the call. A sample from `claude-opus-5` looks like this:

```sse
event: content_block_start
data: {"type":"content_block_start","index":1,"content_block":{"type":"tool_use","id":"toolu_01T1x1fJ34qAmk2tNTrN7Up6","name":"get_weather","input":{}}}
```

The `content_block` holds the type `tool_use`, the call's `id`, the tool's `name`, and an `input` that is an empty object. The real arguments follow in `content_block_delta` events with the same `index`. The assistant can display the tool name right away from this event, save the `id`, and fill in the location once the deltas have supplied it.